Which model IDs can a product use when its customers pay for usage from their own Claude organizations? The newer IDs include `claude-fable-5-2`, `claude-mythos-5-2`, `claude-fable-5-1`, `claude-mythos-5-1`, `claude-fable-5`, `claude-mythos-5`, `claude-mythos-preview`, `claude-opus-5-6`, `claude-opus-5-5`, `claude-opus-5`, `claude-sonnet-5-6`, `claude-sonnet-5-5`, `claude-sonnet-5`, and `claude-haiku-5-5`. The version 4 IDs are `claude-haiku-4-5-20251001`, `claude-opus-4-8`, `claude-opus-4-7`, `claude-opus-4-6`, `claude-sonnet-4-6`, and `claude-opus-4-5-20251101`. Together these twenty make up the supported models for Linked billing, in beta on the Claude API.